Late in a Model Context Protocol (MCP) release cycle, the author of a newly added feature learns it has a release-blocking defect that cannot be fixed safely in the two weeks left. He assumes the release manager will either quietly delete the feature or push the date back.

SEP-3398, an MCP process proposal accepted 2026-10-14, allows neither shortcut. After hard freeze, which starts 1 month before release, taking out the affected new feature and the changes that depend on it is handled like any other emergency change. There must be a qualifying emergency, meaning a critical security vulnerability or a release-blocking correctness or interoperability defect, and the removal must be approved by the same full Core Maintainer vote, with affirmative votes from more than half of those eligible. The rest of the specification is still published on schedule.